`_handle_api_error` is a shared helper in the Python MCP Server Implementation Guide, a reference file of the mcp-builder skill in Anthropic's anthropics/skills repository. It takes an exception and returns a string, and every string it returns begins with "Error:". Its docstring states its job as consistent error formatting across all tools. The guide presents it as the example for its instruction to provide clear, actionable error messages.

```python
def _handle_api_error(e: Exception) -> str:
    '''Consistent error formatting across all tools.'''
```